**Q: If I come back to a Code session in Claude Desktop 3P a few days later, will my tabs in the built-in browser still be there?**

Usually yes, on Claude Desktop on third-party (3P) 20.3155.0 or later. The app keeps a Code session's open tabs on the device, encrypted, and they come back when you open that session's **Browser** pane again within 7 days.

The **Keep cookies** setting in the pane's menu affects this. The app keeps the tabs under the default setting, but not after you select **Until quit**. It also doesn't keep them in a HIPAA-ready organization on the Enterprise Admin Console, and it deletes saved tabs after an admin turns off the built-in browser.